**Decision guide: does a demand letter become a tracked matter in litigation-legal?**

In the Litigation Counsel plugin (`litigation-legal`) of Anthropic's claude-for-legal repository, drafted demand letters are stored under `demand-letters/`. Whether a letter also enters the matter portfolio, the set of disputes logged under `matters/`, is settled after drafting.

**When the question arises.** Once the letter is drafted, the `demand-draft` command (invoked as `/litigation-legal:demand-draft [slug]`, where the slug is the letter's folder name) assesses materiality and offers to create a matter.

**Where the standard comes from.** The materiality assessment uses a heuristic taken from the house file at this path:

```
~/.claude/plugins/config/claude-for-legal/litigation-legal/CLAUDE.md
```

**If you accept the offer.** Two records result:

- A matter row goes into `matters/_log.yaml`, carrying the field shown below.
- The file `matters/[matter-slug]/matter.md` links back to the demand letter's folder.

```yaml
source: demand-letter
```

The `source` value marks the row as one that began with a demand letter, and the link in `matter.md` leads from the matter to the folder where the letter was drafted.

**If the demand is immaterial.** It stays in `demand-letters/` only. The folder's README says of such demands: "They're still a work-product record — just not portfolio-tracked." The letter's folder remains as the record, and the portfolio log has no row for it.